**Q: I'm new to Microsoft Foundry. Is the Code with Claude session on building agents there just a talk, or do people actually build something?**

People build something. The Code with Claude session titled "Build AI agents using Claude in Microsoft Foundry" is a hands-on workshop. According to its description on claude.com, participants provision Claude in Microsoft Foundry, use Claude Code to connect it to a real MCP server, and build a working agent. The description says attendees will leave with running code, and it adds that they will get "a cupcake to prove it." The session's page on claude.com also offers a "Watch recording" option.